Ten model IDs support turning off thinking, the Messages API option under which Claude answers with no reasoning first. The Opus models are `claude-opus-5`, `claude-opus-4-8`, `claude-opus-4-7`, `claude-opus-4-6` and `claude-opus-4-5-20251101`. The Sonnet models are `claude-sonnet-5-5`, `claude-sonnet-5` and `claude-sonnet-4-6`. The Haiku models are `claude-haiku-5-5` and `claude-haiku-4-5-20251001`. Claude Opus 5, Claude Sonnet 5.5 and Claude Haiku 5.5 allow it only at `high` effort or lower.